Whatever language your operations tooling is written in, it can ask a self-hosted worker to shut down one Claude Managed Agents session (a beta capability). From a shell, run `ant beta:environments:work stop`. A PHP tool calls `$client->beta->environments->work->stop()`. Java and Rust chain methods as `client.beta().environments().work().stop()`, while Go and C# capitalize each segment in `client.Beta.Environments.Work.Stop()`. Python, TypeScript and Ruby share the form `client.beta.environments.work.stop()`. Each of these reaches the same endpoint, `POST /v1/environments/{environment_id}/work/{work_id}/stop`.